# How to run a long MCP call as an MCP Task in Claude Managed Agents

Some MCP tool calls need more time than the usual limit for an MCP tool. In Claude Managed Agents (beta, header `managed-agents-2026-04-01`), an MCP server can run such a call as an **MCP Task**, which can stay open for up to 24 hours. The agent is free to do other work meanwhile, and the script that made the call gets the result when the task ends.

**1. Check the prerequisites.** The session must have async tools. The MCP server must support the MCP Tasks extension and protocol version `2026-07-28`.

**2. Confirm the behavior on the MCP server.** The MCP server determines which calls become MCP Tasks.

**3. Choose where to start the task.** If the session requires reauthentication before the task ends, the session goes idle with an error and the script doesn't get the result. The precaution depends on the platform:

- On first-party Claude Managed Agents, reauthentication can be required once a session is several days old. Start long tasks in a new session.
- On Claude Platform on AWS, it is required 6 hours after the last user event. Send a `user.message` before then. Run long tasks on the primary thread, because that message doesn't reauthenticate a subagent's thread.

**4. Handle the usual events.** An MCP Task has the same events as any other MCP tool call, and its `agent.mcp_tool_result` event comes when the call ends.

**5. Plan for runtime and visibility.** The thread stays `running` for as long as the task runs, so runtime accrues. The agent can't see a running task's progress, even if the MCP server reports it.